Diego, a project coordinator, already told the Claude add-in in Outlook to stop asking before it searches his mail. Yet a new approval card pops up, this one mentioning Microsoft 365 tools.

Claude for Outlook has two separate approval paths. The "Always allow mailbox search" switch covers the add-in's own access. Connectors, such as Microsoft 365, are separate from that access, and when Claude searches mail through a connector, that connector's approval is what applies.

Claude asks before each connector action unless Diego has selected the connector's own "Always allow" button on its approval card, for example "Always allow Microsoft 365 tools". The button has limits. Some actions, such as sending mail through the Microsoft 365 connector, need approval every time, and on a direct connection to Anthropic his organization's admins may have removed the button. No setting in the add-in clears the choice afterward.